**Q: One of my users uploaded a plugin to Claude and got a caution banner. Does that mean the scan blocked it?**

No, a caution banner isn't a block. With **Skill and plugin security scanning** on in a Claude Enterprise organization, an uploaded or edited third-party skill or plugin has three possible outcomes. If it passes the scan, it installs normally. If it may carry risk, it stays usable behind a caution banner that the user acknowledges. If it has malicious content, it's blocked and can't be used. Your user's plugin is in the middle category, so they can use it after acknowledging the banner.